Three colleagues at a software studio each need to show their work in action. One maintains a dashboard that runs in the browser, another builds a desktop program for Macs, and the third writes a command-line tool. They want footage of the real software and ask whether the same approach suits all three.

It does with the Video Creation Skills plugin for Claude, which records product demos from the user's web app, macOS app or terminal. A product demo is a video that shows a product being used. The browser dashboard counts as a web app, the desktop program is a macOS app, and the command-line tool runs in a terminal, so each project matches one of the three places the plugin records from. The finished demos are branded, narrated videos with word-synced captions, exported as MP4s.